An analytics lead at a subscription business wants one written reference for each area of the company's data, starting with billing, and does not want to invent a format for every area. Anthropic's Data Analyst plugin, published in the GitHub repository anthropics/knowledge-work-plugins, includes a ready-made starting point. Its data-context-extractor skill contains a Domain Reference File Template at this path:

```
data/skills/data-context-extractor/references/domain-template.md
```

The template is meant for creating reference files for specific data domains, meaning subject areas of a company's data such as revenue, users or marketing. The lead copies it once per domain and replaces the title placeholder `[DOMAIN_NAME]` in `# [DOMAIN_NAME] Tables`. The finished file then holds that domain's tables, metrics and query patterns. The plugin itself is designed primarily for Cowork, Anthropic's agentic desktop application, and also works in Claude Code.